**Q: My Claude chatbot has its role set in the system prompt. How might I lay out the user turn, with the person's question plus my own instructions?**

An example enterprise bot called AcmeBot keeps the role in the system prompt and orders the user turn in three parts. The end user's question comes first, wrapped in XML tags. The rules for interaction follow, and the scenario guidelines (situations with sample replies) come last. Shortened to one item per list:

```text
Here is the user query for you to respond to:
<user_query>
{{USER_QUERY}}
</user_query>

Your rules for interaction are:
    - If unsure, ask for clarification before proceeding

As AcmeBot, you should handle situations along these guidelines:
    - If unclear on a doc: "To ensure accuracy, please clarify section 3.2..."
```

`{{USER_QUERY}}` is the placeholder for the question.